**Pull request monitoring in Claude Code on desktop**

Pull request (PR) monitoring in Claude Code on desktop shows a PR's status directly in the desktop app. It applies to code hosted on GitHub. Once the user opens a PR, Claude Code tracks its status, including which CI (continuous integration) checks pass and which fail. Under the hood, the tracking relies on the GitHub CLI, GitHub's command-line tool. Anthropic announced the feature on February 20, 2026.